`invite_id` is the single path parameter of the Claude API's Delete Invite endpoint, the call that deletes a pending organization invite. It is a string, and its value is the ID of the Invite to be removed. The value replaces the placeholder in `DELETE /v1/organizations/invites/{invite_id}`. With an ID such as `invite_015gWxCN9Hfg2QhZwTK7Mdeu`, the request line becomes:

```
DELETE /v1/organizations/invites/invite_015gWxCN9Hfg2QhZwTK7Mdeu
```